An invoice-processing service used to start Claude's reply with an opening curly brace, forcing the rest to come out as JSON. The developer is moving to a Claude 4.6 model and needs another way to get parseable output.

That opening brace was a prefill, a partial assistant message for Claude to continue. Claude 4.6 and later models and Claude Mythos Preview reject prefill on the last assistant turn with a 400 error.

The first thing to try is asking. The developer describes the output structure in the prompt and tells Claude to conform to it. These newer models can reliably match complex schemas when instructed, especially if the code retries after a mismatch. The Claude API also offers structured outputs, a feature designed specifically to make Claude's responses follow a given schema. The advice is the same for prefills that forced YAML.